A design studio keeps an inventory of files in its Claude projects, synced through the Compliance API. The sync marks a brief as deleted after a 404, although a designer saved that file an hour ago and still has it.

For content in the new projects experience, a 404 from Claude's Compliance API does not prove deletion. Two cases explain this:

- A file ID from before the file's last save usually returns 404 while the file remains. The inventory was holding such an ID.
- The API doesn't return every project in the new projects experience, so a 404 doesn't prove that the project or its files are gone.

Elsewhere, a 404 naming a previously known resource usually means permanent removal. The sync should not apply that rule to these files and projects.